**Q: I want a quick script where Claude checks the internet and prints its reply as it's written. What does that look like in Python?**

With the Anthropic Python SDK, open a Messages API stream and pass the web search tool in `tools`:

```python
client = anthropic.Anthropic()

with client.messages.stream(
    model="claude-opus-5-6",
    max_tokens=1024,
    tools=[{"type": "web_search_20250305", "name": "web_search", "max_uses": 5}],
    messages=[
        {"role": "user", "content": "Is it raining in Lisbon today?"}
    ],
) as stream:
    for text in stream.text_stream:
        print(text, end="", flush=True)
```

The model here is Claude Opus 5.6, and `max_tokens` is 1024. The tool entry has the type `web_search_20250305`, the name `web_search` and `max_uses` of 5. Inside the `with` block, `stream.text_stream` yields pieces of text as they arrive. Passing `end=""` stops `print` from adding line breaks between pieces, and `flush=True` shows each one immediately.